When a person states something about a security control, no check has produced an outcome, so a pass or fail label would misdescribe the record. Pipelines that convert Anthropic Compliance API Security posture activities to the Open Cybersecurity Schema Framework (OCSF) 1.6.0 therefore keep an attestation's value out of `status_id` and out of every other pass or fail value. This restriction concerns `status` on `org_security_control_attestation_updated` activities, whose proper destination is `entity.data.status`.